After an outage, the maker of a pull-request review bot wants to absorb one client's Claude costs for a weekend as an apology. The database has one `client_pays` flag set at sign-up, so the engineer assumes the client must be disconnected on Friday and reconnected on Monday.

No disconnection is needed. Under Linked billing, a beta on the Claude API in which a customer approves charges to their own Claude organization, the payer is chosen on each request. Every request still names the client's user profile. To charge the client, send `billing_policy` as `{"type": "billing_policy", "bill_to": "user_profile"}` with the `user-profiles-billing-2026-10-01` beta header. To pay yourself, omit `billing_policy`, or set `bill_to` to `"self"` and keep the beta header.

One exception applies. If Anthropic has limited your organization to billing customers, the customer must pay, and self-paid requests are refused with `linked_billing_required`.